After a team uploads its own folder of instructions, scripts, and resources for Claude, who can use it? On Claude Platform that upload is a custom Agent Skill, and it stays private to the team's workspace. The rule is different for Skills that Anthropic builds and maintains, marked with the `type` value `anthropic` in a Messages API request: those are open to every user.